**Q: I'm new to OIDC. When someone signs in to our gateway through Claude Desktop SSO, what does the gateway actually learn about them, and how can I check?**

The gateway receives an ID token, whose fields are called claims. With Claude Desktop's default scopes, `openid profile email offline_access`, that token holds the standard OpenID Connect (OIDC) claims `sub`, `email`, and `name`. It also holds whatever your identity provider chooses to include for the `profile` scope, so the full list depends on the provider.

To see the exact contents, look at the `Authorization: Bearer` value on a request that reaches your gateway. Take the middle segment of that value and base64-decode it. Since Claude Desktop forwards the token unchanged, the decoded claims are the ones your provider issued.